After tuning the wording of Claude's plan for his fake test inputs, Devon, a QA engineer, reruns his parsing script. His edits vanish, because the script saves whichever plan it finds in the latest response.

A guard for this appears in the Python parsing code of the Claude Cookbook recipe "Generate synthetic test data for your prompt template", which calls `claude-sonnet-5-5` through the Claude API. Planning text is the `<planning>` block that describes what realistic values for the template's variables look like. The recipe stores a newly found plan only when `planning_text` is still empty:

```python
planning_match = re.search(r"<planning>(.*?)</planning>", result, re.DOTALL)
if planning_match and not planning_text:
    planning_text = "<planning>\n" + planning_match.group(1).strip() + "\n</planning>"
```

Here `result` is Claude's response text. Once Devon's edited plan is in `planning_text`, the condition is false. His version is not overwritten and stays the same for every later test case he generates.